**`source_type`: `direct` or `scim`**

`source_type` on a Claude Compliance API group record tells how the group originated. The value `direct` marks a group created manually through claude.ai, and `scim` marks one synced from an external identity provider through SCIM (System for Cross-domain Identity Management). The `roles` array holds assigned role IDs, which match those from List Compliance Roles.

```json
{
  "id": "rbac_group_01P9qRsTuVwXyZa2BcDeFgHjK",
  "name": "Engineering",
  "description": "Engineering team members",
  "source_type": "scim",
  "roles": ["rbac_role_01N2pQrS8tUvWxYz5AbCdEfGh"],
  "created_at": "2025-06-01T10:00:00Z",
  "updated_at": "2025-06-15T14:30:00Z"
}
```